**Q: Our webhook handler uses `data.id` to work out which resource an Anthropic event is about. Is that still the recommended field?**

No, `data.id` is deprecated. Version 1.21.0 of the Anthropic TypeScript SDK, released on 2026-12-14, added named resource IDs to webhook event data and deprecated `data.id` in the same change.

A named resource ID states in its field name which kind of resource it identifies, and `session_id` is one example. Update the handler to read the named field in the event data, such as `session_id`, wherever it currently reads `data.id`.